A platform engineer at a logistics company likes that developers can start Claude Code sessions from a browser, but she wants those sessions to execute on machines her own team runs. She has been sketching a home-made job queue to get there.

Claude Code has a feature for this goal, the self-hosted environment. It runs Claude Code cloud sessions on infrastructure that the organization operates. The work is executed by runners, which are processes the organization deploys on its own hosts. Developers still start sessions from claude.ai, and a runner that is polling for work picks up the session routed to its environment.

She should check the company's plan before designing anything. Self-hosted environments are in public beta, and they are offered on Team and Enterprise plans.